**Q: Claude did something I didn't expect on a pull request, and its comment doesn't tell me enough. Where can I see what it actually did during the run?**

Open the GitHub Action log for Claude's run. For Claude Code Action (`anthropics/claude-code-action`), that log holds the full execution trace, and it is where the action's FAQ directs anyone debugging what Claude is doing. The comment on the pull request or issue carries progress updates, task checkboxes and final results. The execution trace is in the log, so find the workflow run in which Claude was invoked and read it there.